Claude Tag, which puts Claude in Slack as a teammate, is set up from settings and can be set up in one sitting, according to Anthropic's description of its "Claude Tag on-call" webinar. The agenda for that webinar closed with a walkthrough of setup, intended to let attendees do the same on their own channel the next day. It also included what admins control.